Two sister companies want the same thing, a private route from Claude to tool servers on their internal networks. One is a veterinary clinic group writing its own app on the Claude API, and the other uses Claude Enterprise. A shared platform engineer hopes to write one operations guide for both.

The feature is MCP tunnels, which connect Claude to MCP (Model Context Protocol) servers, but one guide will not cover both companies. On Claude Platform, MCP tunnels are in research preview, so the clinic group has to request access through the form at https://claude.com/form/mcp-tunnels before trying them. Claude Enterprise has its own separate steps for three tasks: tracking expiry dates, responding to a compromised MCP tunnel, and removing an MCP tunnel. The engineer should keep the Claude Platform procedures for the clinic group and follow the Claude Enterprise ones for the other company.